During code review at a comic-book marketplace, a reviewer stops on a line that saves each Claude-written catalogue sheet under the name reported for it. The author says the names are friendlier to read.

For files from a Claude Managed Agents (beta) session, the reviewer is right to object. The value of `entry.filename()` was chosen by the agent or by whoever uploaded the file, not by the marketplace's code, so it should not become a local path. In the Anthropic Java SDK, write to `outDir.resolve(entry.id())`, which uses the file ID.

```java
// entry comes from client.beta().files().list(...); outDir is a local folder
try (var download = client.files().download(entry.id())) {
    Files.copy(download.body(), outDir.resolve(entry.id()), StandardCopyOption.REPLACE_EXISTING);
}
System.out.println(entry.id() + " " + entry.filename());
```

The author loses nothing readable. The last line prints the filename beside the ID, so staff can still match a saved file to the sheet it holds.